# Worked Example: Chasing Unpaid Invoices with Claude Duet

This example follows a business owner who uses Claude Duet, Anthropic's proactive agent in research preview, powered by Opus 5.5. Finding unpaid invoices and drafting reminders is one of the business jobs that Claude Duet takes on, along with preparing payroll for review and getting contracts ready to send.

**The request.** The owner opens the Claude Duet app and asks it, by voice or by text, to find unpaid invoices and draft reminders. No prompts or setup are needed. The request joins the one thread that holds the owner's history, and Claude Duet remembers what was said there before.

**The work.** Claude Duet locates the unpaid invoices and writes the drafts. The owner can see what it has done and what it is doing, and can steer it.

**The approval.** Sending messages is a sensitive operation, as is paying, so Claude Duet asks the owner before sending the reminders. According to Anthropic, approvals, logins and safety checks run in the user's own cloud computer, so sensitive details stay private.

**A larger follow-up.** Suppose the owner next asks for a deck. Claude Duet returns finished work like a doc, sheet or deck for the user to review. Larger tasks, such as building a deck or a financial model, require more model turns and background work.

**The effect on usage.** For the duration of the research preview, Claude Duet shares the plan's usage limits with the rest of Claude and uses them differently than a typical conversation. Its background checks count toward those limits too.